**`terraform plan` dies with "Cannot tell whether the resource exists". Is my state broken?**

The resources are still in state. The Anthropic Terraform provider hits this on the Claude API when it manages service accounts, workspace service accounts or federation resources with a federation profile or login that lacks `org:admin`, or with a login whose person is no longer an organization admin. The API replies "not found", leaving Terraform unable to determine whether the resources still exist. `terraform plan`, `terraform apply` and `terraform destroy` all halt with an error like that one and retain the resources in state.

Give the provider block that manages them a credential with `org:admin`. Its user or service account must hold the admin organization role. Then rerun the command.